**Which model is eating my tokens?**

*Hi all! My agent, built on the Claude Agent SDK, runs Opus as the main agent and hands smaller jobs to Haiku subagents. The total cost is one lump number. Is there any way to see how it splits between the two?*

Yes. The result message carries a map from model name to that model's token counts and cost. It is called `modelUsage` in TypeScript and `ResultMessage.model_usage` in Python, and a setup like yours is the case it's meant for.

The map counts subagent requests alongside the top-level loop, so your Haiku work appears in it. The result's `usage` field won't help here, because it leaves subagents out. Like `total_cost_usd`, the map is a running total for the call, and its cost figures are client-side estimates rather than billing data.